**I'm signed in with my work Microsoft account, yet installing Claude for Outlook for myself never completes. Which permission should I ask IT about?**

Ask about the My Marketplace Apps user role in Exchange Online. That role controls whether people can install add-ins from the store for themselves. Microsoft enables it for everyone by default, so a blocked self-install may mean that your organization removed it.

Your Microsoft 365 administrator has two ways to fix this: assign you the My Marketplace Apps role so you can install Claude for Outlook yourself, or deploy Claude for Outlook to the organization through the Microsoft 365 Admin Center. Before you write to them, check that the account on the listing page is the same one you use in Outlook, since add-ins install on a mailbox.